**Q: Our team uses Claude Tag in Slack. Can we tell Claude to work harder on one thread? And did admins get anything new around the same time?**

The Claude Code 2.1.352 changelog lists two Claude Tag additions, one for each of your questions.

The first is effort control in Slack. Mention Claude with `!effort` and a level to set how hard it works in that thread, for example:

```
!effort xhigh
```

The second is for admins: allowed domains in access bundles gained path patterns. With them, admins can allow only some paths on a domain.